**Q: If a real person started the Claude Code session, the token always has their email, so I can use that as my lookup key. Correct?**

That assumption will fail. In session tokens for Claude Code self-hosted environments (public beta, Team and Enterprise plans), both email claims, `act.email` and `account_email`, are optional even for user-created sessions. Anthropic records them at session creation only when the creating request's credentials carry an email, and a session dispatched from the CLI can lack both.

Key identity on `act.sub` or `ccr:account_id` instead. For a user, `act.sub` has the form `user:<id>`, and `ccr:account_id` is that user's Anthropic account ID. Read `act.email` when it's present and you need an address, but don't require it.